`BetaManagedAgentsDeltaContent` is a content fragment object in the beta Sessions API for Claude Managed Agents. Its `type` is `"content_delta"`, and its `content` field holds a `BetaManagedAgentsTextBlock`, which has `type: "text"` and a `text` string of minimum length 1. That block is a partial element of the content array, typed like the element itself, in the same shape that the buffered `agent.message` carries in its content.

```json
{
  "type": "content_delta",
  "content": { "type": "text", "text": "Hello" }
}
```